A portfolio manager sees a believable comparison number next to a family's returns and asks whether it is really the yardstick that family is measured against. The portfolio-rebalance-review skill in Anthropic's Claude for Financial Advisors plugin warns that a portfolio platform's benchmark fields can return a plausible return for an asset-class index rather than the household's assigned benchmark, "a real figure answering a different question." Claude is told to present a benchmark return as the household's only when the data it came from ties it to that household or account. A performance report stating the household's benchmark does that; a bare benchmark field returned for a position or an index does not. Otherwise Claude names what the return is measured against or marks the comparison "— pending assigned benchmark".